Alice is known as `usr_abc123` in a developer's user database, and her MCP credentials are about to go into a Claude Managed Agents vault. Both her name and that ID can be recorded when the vault is created. In Go, the name becomes the vault's label and the ID is stored under the key `external_user_id` in a string map. The fields are `DisplayName` and `Metadata` of `anthropic.BetaVaultNewParams`.

```go
params := anthropic.BetaVaultNewParams{
    DisplayName: "Alice",
    Metadata: map[string]string{
        "external_user_id": "usr_abc123",
    },
}
vault, err := client.Beta.Vaults.New(ctx, params)
```